**Briefing: Spotify's Code with Claude session in London**

**Speaker and title.** Niklas Gustavsson, Chief Architect & VP of Engineering at Spotify, gave a session at Code with Claude in London called "Coding is no longer the constraint: scaling DevEx to teams and agents at Spotify." DevEx is short for developer experience, and the talk set out Spotify's bets on developer experience for agents. A recording of the session is offered on its page on claude.com.

**The numbers behind the title.** The session description gave two figures for Spotify. First, 96% of its engineers coded with AI. Second, the frequency of pull requests (PRs, the proposed code changes that engineers submit for merging) was up 60%. From these figures the description drew the conclusion that gives the talk its name: the constraint at Spotify had moved from writing code to orchestrating it.

**The agent.** Gustavsson's talk covered how Spotify built Honk, a background coding agent. Honk runs on the Agent SDK.

**The position on guardrails.** Spotify's view, as presented in the session, is that firmer guardrails are "accelerators, not constraints." The session description listed the reasons for this view, alongside Spotify's bets on developer experience for agents, as what attendees would take away from the talk.